**Q: One request in my Claude API Message Batch failed. I read `result.error.type` expecting the specific failure and got just `"error"`. Why?**

The error is nested one level deeper than you looked. A failed request appears in the batch results as a `BetaMessageBatchErroredResult`, with `type: "errored"` and an `error` field of type `BetaErrorResponse`. That wrapper has three members: `type`, whose value is `"error"`; a nested `error` object of type `BetaErrorObject`; and `request_id`, which is a string or null. The specific failure is at `result.error.error`. In Python, with `item` as one parsed line of the `.jsonl` results:

```python
if item["result"]["type"] == "errored":
    response = item["result"]["error"]
    print(response["error"], response["request_id"])
```

Allow for `request_id` being null in your logging code.